Two engineers at a health-tracking startup share a desk. Aiko has her work tools linked to Claude, while Ben joined this week and has linked nothing. Both want to know what they need to type to get a morning update.

The `/standup` skill in the Engineering plugin of Anthropic's knowledge-work-plugins repository takes input in two ways. Option A, "Let me pull it", suits Aiko: if tools are connected, she just says `/standup` and Claude gathers everything automatically. Option B, "Tell me what you did", suits Ben: he describes his day in a sentence. The skill's own example reads:

```
Worked on the auth migration, reviewed 3 PRs, got blocked on the API rate limiting issue.
```

That one sentence covers work done, pull requests reviewed and a blocker, and Claude structures it into a standup update.